# Pull request description: Resumable Messages support in our Java and C# batch workers

This change adds the beta Resumable Messages feature (`resumption-2026-10-08`) to the two workers that submit `claude-sonnet-5-6` jobs to the Claude Message Batches API. With the feature on, a request can pause mid-turn and return a token for continuing it.

## Result parsing

Both workers previously marked a job done on `succeeded`. They now check the message for a pause first: when the resumption field exists and its `type` is `available`, the job is paused and the token is saved. The names differ between SDKs:

| API name | Java, PHP | C#, Go |
| --- | --- | --- |
| `stop_details` | `stopDetails` | `StopDetails` |
| `resumption` | `resumption` | `Resumption` |
| `token` | `token` | `Token` |
| `content` | `content` | `Content` |

## Validation before submission

The request builder now refuses three cases:

1. **A server timeout on a batch request.** Batch requests can't set it. The Java check looks for `serverTimeoutMinutes` and the C# check for `ServerTimeoutMinutes` (`server_timeout_minutes` in the API). Reviewers should know that a request reaching the default server timeout might keep running; if it pauses, the normal resume path handles it.
2. **A turn with `fallbacks` or `speed` being moved into a batch.** Such turns can't make that move. In C# the fields are `Fallbacks` and `Speed`.
3. **An `available_on_other_model` token.** A refusal on `/v1/messages` can return this token for a retry on another model. Batches don't accept it, so the builder hands it to the `/v1/messages` client.

## Not included

The PHP and Go columns are listed for the planned ports, and no PHP or Go code changes here.